**Q: Am I paying for my first-choice model to refuse over and over in a chat that already fell back once?**

Usually not, because of sticky routing. In the Claude API's server-side fallback beta (`server-side-fallback-2026-07-01`), once a fallback model has answered a refused request, later requests for that conversation that set `fallbacks` go directly to it. The settings in that model's `fallbacks` entry apply, and the requested model neither runs nor is billed. Such a turn has no `fallback` block, and `usage.iterations` shows `fallback_message` with no entry for the requested model.

The routing is best effort: the requested model can run again at any time, so write code that handles either outcome.